Oleg left his job to sell a bookkeeping service to restaurants. He has sent dozens of introductory messages to owners he has never met, heard nothing back, and still has no paying client.

His problem matches `get-customers`, a skill that comes with SuperMe, a plugin in the Claude marketplace. The SuperMe listing says this skill is meant for when the user asks how to get customers, launch or grow. It applies even to casual questions, and the listing's examples are "how do I get my first 10 customers", "which channel should we test first" and "nobody replies to my cold emails". The last of these is a complaint more than a question, and it is nearly Oleg's situation word for word.

He can select "Add to Claude" on the SuperMe listing, then describe what he sells, whom he has contacted, and ask how to win his first clients.